**Why does our spiffe-helper systemd unit have `RuntimeDirectory` lines? I inherited this Idira SWA and Claude setup and want to trim it.**

Keep them. On a VM or bare-metal host, spiffe-helper writes the Secure Workload Access (SWA) identity token for the Claude API under `cert_dir`, here `/run/swa-agent/anthropic`. That directory is on tmpfs so the token never lands on disk, and a reboot clears tmpfs. The service therefore has to create the directory when it starts, which these systemd settings do:

```text
RuntimeDirectory=swa-agent/anthropic
RuntimeDirectoryMode=0700
```

While you're in the unit, confirm that it runs `spiffe-helper -config helper.conf` as the same user as your workload, and that only the workload can read the token file.